An evaluation run over many ticket test cases should continue when Claude declines one of them. Anthropic's Python evaluation function for ticket routing achieves this by scoring the declined ticket as incorrect, whereas the deployed version raises a `RuntimeError`. The four returned values are summary, intent, correctness and token usage, and the trigger is a `stop_reason` of `"refusal"` on the response `message`:

```python
if message.stop_reason == "refusal":
    return "", "", False, usage
```